A volunteer at a community help desk keeps meeting people with legal trouble and no money for a lawyer, and she wants to know whether Claude can reach any affordable legal tools on their behalf. Anthropic's "Claude for the legal industry" release introduced four public-service MCP connectors, which are links that let Claude interact with outside systems: BoardWise, Courtroom5, Descrybe and Free Law Project. Free and low-cost tools from these four organizations are available to Claude users through those connectors. They cover different needs. BoardWise serves licensed professionals facing state board matters, Courtroom5 serves civil litigants without an attorney, Descrybe offers research tools for primary law, and Free Law Project connects Claude to CourtListener's court data.